Suppose you want Claude to control a desktop, with an approval callback of your own, and would rather not write the loop. You provide two things: the callback, and a driver, which can be a partner's or one you write in Python or TypeScript. The SDK then runs both the loop and that callback. The feature is the SDK computer toolset, a beta class in Claude's Python and TypeScript SDKs for the `computer_toolset_20260801` version of the computer use tool.